**If I break my huge CLAUDE.md into smaller files and pull them in with @ imports, will Claude Code use less context?**

It won't. An `@path/to/import` line in CLAUDE.md, Claude Code's persistent instruction file, brings the other file into context together with the CLAUDE.md that imports it. The total text Claude loads stays the same, so imports are an organizing tool and save nothing on context.

To reduce what loads, use path-scoped rules under `.claude/rules/`. These are instructions tied to certain files, and they load only when Claude works with files that match. Guidance that concerns only one area of the codebase, such as your API handlers, is a good candidate to move out of CLAUDE.md and into such a rule.